**Claude Code says cross-session messages are being turned away, and the warning points at a bad `crossSessionInbound` value in managed settings. I thought invalid values were simply ignored?**

They are ignored in user, project, local, and `--settings` files, where the effect is that messages can be held for your approval. Managed settings work differently. There, Claude Code reads an unrecognized `crossSessionInbound` value as `refuse`, the most restrictive of the three valid values, and cross-session messages are turned away until an administrator corrects it.

Ask your administrator to set the key to `"accept"`, `"hold"`, or `"refuse"`, or to remove it. A typo such as `"reject"` is enough to cause this.